**Q: Does `total_input_tokens` in the Claude Code status line include cached tokens? And is `total_output_tokens` everything generated across my whole session?**

Yes to the first, no to the second. In the JSON that Claude Code sends to a status line script, `context_window.total_input_tokens` adds up three counts: `input_tokens`, `cache_creation_input_tokens` (tokens written to the cache), and `cache_read_input_tokens` (tokens read from it). With values of 8,500, 5,000, and 2,000, the total is 15,500.

`context_window.total_output_tokens` is not a running session tally. It holds the output tokens from the most recent response only.